Compaction shortens a conversation history with a summary, and on Claude Fable 5.2 it avoids the invalid-thinking error on one condition: no earlier turns are kept after the summary. Context editing is the other option for trimming history without that error. The error arises because Claude Fable 5.2 uses preserved thinking, so harness edits to the system prompt, tools, or earlier messages invalidate the thinking blocks that follow, and the Messages API rejects such a request by default.